**Code review: an inventory agent's tool loop (Claude Messages API, Python SDK)**

The pull request runs this call once per step of a tool loop. `tools` holds the tool definitions, and `messages` holds the conversation so far.

```python
client = anthropic.Anthropic()

response = client.messages.create(
    model="claude-opus-5-6",
    max_tokens=16000,  # caps the whole task
    thinking={"type": "adaptive", "display": "summarized"},
    tools=tools,
    messages=messages,
)
```

Adaptive thinking includes interleaved thinking, meaning that Claude can think again after each tool result. Three comments follow from that.

**1. The inline comment is wrong.** The value 16000 is a per-request limit. Each pass through the loop is its own request, so `max_tokens` can't cap the task. If you want Claude to have a target for the full turn, look at a task budget.

**2. Reconsider stripping thinking blocks.** Your description proposes removing them from `messages` before the next step. Each response should go back whole, thinking blocks included, when you return a tool result. There is a caching cost too: interleaving puts more of these blocks between results, so clearing or dropping one invalidates more of what was cached.

**3. The "no reasoning after some lookups" report may not be a bug.** When the following call is obvious, Claude Opus 5.6 often goes ahead without thinking. If it hurries past results that deserve attention, either increase effort or put a request for reflection in the system prompt. This wording does the job:

```text
After each tool result, reflect on what it shows and plan your next step before you act.
```